# Pre-release checklist for handler-based app tools in an MCP App

This checklist covers an MCP App whose view (one rendered instance of its UI in Claude) defines app tools with hand-written JSON Schema. App tools let Claude change what the view shows. In this style, the `onlisttools` handler returns the tool definitions and `oncalltool` runs each call.

**The capability is declared.** The TypeScript `App` constructor receives the second argument shown here:

```ts
const app = new App(
  { name: "Shopping list", version: "1.0.0" },
  { tools: { listChanged: true } }
);
```

**List changes are announced.** Whenever `onlisttools` would return a different list, the view calls:

```ts
app.sendToolListChanged();
```

That method requires `@modelcontextprotocol/ext-apps` 1.7.0 or later, so confirm the version your view loads.

**A live test passes in Claude on the web.** With the server added as a custom connector, begin a new conversation with the unified Claude experience, which combines chat and Cowork, and switch the message box's permission setting to **Manual**. The first message asks Claude to open the app and names the connector. The second message requests the change. For a shopping list with an `add_item` tool titled **Add item**, asking for milk should bring an approval request for **Add item**, and milk should show up in the view once you allow it.

**A silent test has been explained.** If Claude shows no approval request and doesn't run the tool, first rule out the causes of Claude finding no tools in the view, such as asking for the change in the same message that opened the app. When none of them applies, the organization you test in may lack access to app tools.

**The app works without app tools.** Not every organization has them, and the rest of the view keeps working in one that doesn't.